**Checking whether a telemetry destination receives deliveries**

A workspace's OpenTelemetry spans go to every enabled destination that covers it, so it matters whether a given destination is on or off. In the Anthropic Terraform provider, the `anthropic_telemetry_destination` resource exposes this through a pair of nested attributes named `enabled` and `disabled`. Both sit under `state`, which a configuration can read but cannot set. Running `terraform apply -replace` does produce an enabled destination, but it deletes the old one first, so export stops if the API refuses the new one.